The compaction API provides server-side context summarization on the Claude API. Anthropic launched it in beta on February 5, 2026, with availability on Claude Opus 4.6. Because the context is summarized on the server, the compaction API allows effectively infinite conversations. It is distinct from client-side compaction, which was added earlier to the Python and TypeScript SDKs for use with `tool_runner`.